# Worked example: joining a Zoom Video SDK session from Unity

The Zoom plugin is a Claude plugin for planning, building and debugging Zoom integrations. It lives at `partner-built/zoom-plugin` in the anthropics/knowledge-work-plugins repository on GitHub. Its video-sdk skill includes an example called the Unity Session Join Pattern, a single C# method that joins a Zoom Video SDK session from Unity:

```csharp
public async Task JoinVideoSession(string sessionName, string userName)
{
    var token = await tokenClient.FetchVideoToken(sessionName, userName);

    zoomSdk.Initialize(initParams);
    zoomSdk.OnSessionJoin += HandleSessionJoin;

    zoomSdk.JoinSession(sessionName, userName, token);

    zoomSdk.GetAudioHelper().StartAudio();
    zoomSdk.GetVideoHelper().StartVideo();
}
```

The signature, `public async Task JoinVideoSession(string sessionName, string userName)`, takes two strings: the name of the session and the name of the user. Follow those two values through the body. Both are first handed to `tokenClient.FetchVideoToken`, and the method awaits the result and stores it in `token`. They appear again, together with that token, as the three arguments of `zoomSdk.JoinSession`.

Two statements sit between the token fetch and the join. The first, `zoomSdk.Initialize(initParams)`, initializes the SDK. The second, `zoomSdk.OnSessionJoin += HandleSessionJoin`, subscribes an event handler, which is a method that runs when an event is raised. The position of this line is part of the pattern: the `OnSessionJoin` handler is attached once `Initialize` has been called and ahead of the `JoinSession` call.

Read from top to bottom, the method therefore has five stages. It fetches a token, initializes the SDK, subscribes to `OnSessionJoin`, joins the session, and finally starts audio and video.